After cleaning out her Claude history, data analyst Ingrid notices that some sandbox work is gone while other runs from the same month remain. She suspects a bug.

The difference comes from how each cloud session began. Her company uses the new unified Claude experience (Chat and Cowork unified, on Enterprise plans), where Claude moves a chat into a cloud session when a task needs code or files. When such a conversation is deleted, the cloud sessions Claude started in it are deleted too, transcripts included. This holds whether a member deletes the conversation, its project is deleted, or the retention period removes it. The deletion finishes in the background after the conversation is removed.

Cowork cloud sessions that a member starts directly, including in a project, aren't covered by custom data retention. They are kept until Ingrid deletes them herself.